**Worked Example: Troubleshooting a Checkout Integration with the PayPal Plugin for Claude**

Consider a developer who is building a PayPal checkout and has added the PayPal plugin to Claude. This example follows one possible path through the plugin's components.

For help with writing the integration, the relevant skill is paypal-best-practices, which supplies PayPal integration guidance, code examples and best practices. Checkout is among its listed uses, as are card fields, BNPL (buy now, pay later), Pay Later, Venmo, subscriptions, invoicing, disputes, payouts, webhooks, APMs (alternative payment methods), JS SDK v5 and JS SDK v6.

Suppose a PayPal API call then fails with an error message. The developer turns to this command:

```
/explain-error
```

Its job is to explain the error code or message and to provide actionable solutions.

To check the plugin's own configuration, the developer can run:

```
/setup
```

That command configures the plugin by verifying credentials, testing the MCP (Model Context Protocol) server connection and showing the active environment.

If the integration still has issues, a broader diagnosis is available:

```
/doctor
```

This command scans the developer's codebase, environment and API usage patterns, diagnoses PayPal integration issues from what it finds, and then offers targeted fixes.

Besides these commands and the skill, the plugin includes a component named PreToolUse, which runs before a tool call.